A company that keeps staging and production in separate Microsoft Entra tenants cannot cover both with one Anthropic registration when its Azure workloads federate with the Claude API. The issuer URL, `https://login.microsoftonline.com/<TENANT_ID>/v2.0` for v2.0 tokens, differs by tenant, so each tenant gets a federation issuer of its own. What the two records share is their `jwks` setting. Entra makes an OpenID Connect (OIDC) discovery document available at the issuer URL, and the setting that fits is discovery mode:

```json
{ "jwks": { "type": "discovery" } }
```